**Tool output in my Compliance API remote session transcripts keeps getting cut off. I tried `tool_result_max_bytes=0` to turn the cap off and it didn't work. Why?**

Zero is not a valid value. To ask for the server maximum, pass `-1`. The remote session messages endpoint has two byte caps, each defaulting to 10000 with a top value of 2147483647: `tool_use_input_max_bytes` applies to each tool-use input, and `tool_result_max_bytes` applies to each text item inside a tool result.

```
GET /v1/compliance/apps/sessions/remote/{claude_remote_session_id}/messages?tool_result_max_bytes=-1&tool_use_input_max_bytes=-1
```

Cuts fall on a code-point boundary, and any block that a cap shortened has `truncated: true`. Even with `-1`, the server-side maximum still applies, and arguments or results that were withheld stay withheld.